The quick access shortcut and the voice shortcut are the two shortcuts of quick entry, the Claude Desktop feature on Mac for reaching Claude from any app. The first opens a text box for a message (double-tap Option by default), and the second starts voice dictation on macOS 14 or later. Each can be turned off separately, so a user may disable only the quick access shortcut, only the voice shortcut, or both. The controls are in **Settings > Desktop app** (**Settings > System**, under **This computer**, in the older layout).